"Who picked the limits on our account?" A developer new to the Claude API might ask this after opening the Claude Console and finding rate limits and spend limits already in place. Nobody in the organization had to pick them. Claude API limits are organized into usage tiers, each with its own monthly cost cap and per-minute caps, and organizations are assigned to a usage tier automatically.